`FileMetadata`, `FileUploadParams`, `DocumentBlockParam` and `Paths` are the four classes imported by a Java program that uploads a PDF from a path to the Claude Files API and references it in a document block. `Paths` comes from the Java standard library and locates the PDF. `FileUploadParams` describes the upload, `FileMetadata` is the upload's result, and `DocumentBlockParam` refers to the file from a message. Using `client.files()` with no beta header requires Claude Java SDK 2.56.0 or later.

```java
import com.anthropic.models.files.FileMetadata;
import com.anthropic.models.files.FileUploadParams;
import com.anthropic.models.messages.DocumentBlockParam;
import java.nio.file.Paths;
```